**Offering fast mode in Claude Desktop's Code sessions**

The engineers on Hannah's mobile team asked why they could not pick fast mode when working in Code in Claude Desktop. Hannah maintains the list of models in the company's managed configuration, and that list names one Claude model in two separate entries.

That list is the `inferenceModels` key. In Claude Desktop v20.10192.0, released 2026-12-29, its entries gained a field called `supportsFastMode`, which offers fast mode in Code. Hannah sets `supportsFastMode` on the entry for the model that her engineers use.

Her duplicate entries matter. When several `inferenceModels` entries name the same Claude model, `supportsFastMode` has to be set on all of them, so she adds it to both entries and not only to the first one in the list.